Flows, APIs, AI agents and MCP servers on the Celigo platform, among other callers, can all invoke the same reusable piece of logic when lookups, imports, transforms and branching are wrapped behind input/output contracts. Celigo calls these building blocks tool resources. The skill for constructing them in the Celigo plugin, listed in the Claude marketplace, is building-tools.